Ravi deactivated a departing analyst in the company's identity provider a moment ago. His manager asks whether her Claude access, including Claude Code on a remote server through Claude Desktop's SSH sessions, has already ended.

A member removed from a Claude organization normally has their sign-ins end within a few minutes. Ravi's company manages membership through SCIM, so those few minutes start only once the identity provider has sent the change, which may be later than his click.

He confirms the result at claude.ai under **Organization settings > Members** by checking that the analyst is gone. One more check applies to her. Her email address was changed in the identity provider last year after a name change, so Ravi looks on the **Members** page for the earlier address as well as the current one.